**Pasting a command line and checking a server's scope in VS Code**

Someone working with MCP servers in VS Code could, from Claude Code 2.1.336 on December 3, 2026, paste a plain command line into Command and have it split. They could also see how a claude.ai connector's sign-in ended and, when using the new look of the extension, read a server's address and scope on its page. All three changes were made to the MCP dialogs of the Claude Code VS Code extension.